The first draft of a marina booking assistant points its "bill my own Claude organization" button straight at a sign-in page with a plain link. A static link can't start Linked billing, which belongs to the Claude Platform OAuth beta. The click has to reach the back end, which then does three things in order:

1. It creates a `state` value and a PKCE code verifier, a random secret, and stores both against the browser session and the marina's record.
2. It sends a pushed authorization request to `auth.claude.com`, passing the approval's details from the server.
3. It redirects the browser to `https://auth.claude.com/oauth/authorize` with the app's `client_id` and the `request_uri` from the response.

The order matters because the request carries the `state` and a challenge made from the verifier, and the redirect needs the `request_uri`. Every click repeats all three steps.